**Q: We already have an Anthropic commitment. I assume we can just go ahead and spend some of it on Snowflake through Claude Marketplace, with no sign-up step?**

Not automatically. Claude Marketplace does let companies with an Anthropic commitment put part of that commitment toward partner tools their teams already rely on, such as Snowflake and Vercel, without a new budget request. However, as of Anthropic's article of September 23, 2026, using a commitment this way was in limited preview. Customers with a commitment had to talk to their account team or submit a request to find out whether they were eligible. Having the commitment was the starting condition, and eligibility still had to be checked.